The `upstream` key sits beside `routes` in the Helm `values.yaml` of a Claude Enterprise MCP tunnel. Its `allowed_ips` list determines which addresses the stack's proxy can reach, and it takes the place of the default private ranges instead of extending them. As a defense against server-side request forgery, enter the narrowest IPv4 ranges that still cover every server you route to.

```yaml
gateway:
  config:
    routes:
      search: http://10.0.12.7:9000
    upstream:
      allowed_ips:
        - <ipv4-range>
```